**Clearing old tool results once a token threshold is crossed**

To have older tool results removed only when a conversation grows past a chosen size, give the Claude API a token threshold. After the conversation passes that number, the API itself strips the older matching blocks, and it does so before the model sees the request. The threshold is the `trigger` of the `clear_tool_uses` edit in context editing, which needs the beta `context-management-2025-06-27`. In Python the trigger is written like this:

```python
"trigger": {"type": "input_tokens", "value": 150_000}
```